**Q: When editing an unpacked deck, I assume I should finish adding, deleting and reordering slides before I touch any text. Is that the right order?**

That is the order the pptx skill in Anthropic's anthropics/skills repository prescribes: all structural work first, content edits afterwards. Two of the skill's scripts explain the rule. `add_slide.py`, which duplicates slides, copies a slide file verbatim, so duplicating a slide you have already edited clones your edits along with it. `clean.py`, which removes unreferenced parts, deletes any slide that is missing from `<p:sldIdLst>`, the slide list in `ppt/presentation.xml`. That includes a slide you have just written. Settling which slides exist and in what order, then editing their content, avoids both problems.